**Pointing tool settings at an MCP server**

After an MCP server is defined in the `mcp_servers` array of a Claude Managed Agents agent, its tools are configured elsewhere, in the `tools` array, and the server's name links the two places. The linking value goes in `mcp_server_name` on an entry of type `mcp_toolset`. It cannot be omitted, it must equal one of the names in `mcp_servers`, and its length is limited to between 1 and 255 characters. Both arrays belong to the agent created by the beta call `POST /v1/agents` with header value `managed-agents-2026-04-01`.

```json
"tools": [{"type": "mcp_toolset", "mcp_server_name": "wiki"}]
```